A list of reusable scripts, references and assets is what a skill author needs before building a Claude Code skill's directories. The list comes from taking every concrete usage example, thinking through how it would be carried out from scratch, and then noting which resources would be helpful for running that workflow again and again. In the plugin-dev plugin from anthropics/claude-plugins-official, the skill-development skill makes this analysis Step 2 of its Skill Creation Process, the planning of reusable skill contents.